**Is the improvement worth the overhead?**

An engineering manager, Ingrid, is asked to approve a lengthy code-style skill for her team's Claude Code setup. The author says the `SKILL.md` instructions give better results. Ingrid suspects they also make each task slower and more token-hungry, and she wants both sides in numbers.

The skill-creator plugin for Claude Code produces that comparison. After running the test cases, it aggregates three measures for with-skill versus without-skill runs:

- pass rate
- time
- tokens

The results go into `benchmark.json`. With them, Ingrid can weigh the improvement in pass rate against the token and time overhead before she decides.

To get the file, the author installs the plugin in a terminal session with `/plugin install skill-creator@claude-plugins-official` and asks Claude to evaluate the skill, in the style of `evaluate my summarize-changes skill with skill-creator`.